An engineering director at a software company has been asked how long it might take to add an AI helper to her product, and she wants a real example to anchor her estimate. Anthropic's Grafana case study gives two figures from Grafana Labs. The company built prototypes of Grafana Assistant, its Claude-powered multi-agent assistant for observability data, in under one week, and it reached a full private preview in under eight weeks. The case study connects this speed to a straightforward implementation, helped by comprehensive documentation and Grafana's open-source nature, which let the team move quickly from concept to working prototype. The figures describe Grafana Labs' own project, and the eight-week milestone was a private preview.